# The Claude Enterprise seat migration: one seat type in place of two

Anthropic is retiring the Standard and Premium seats in Claude Enterprise. A single seat type, the Claude Enterprise seat, takes their place, and usage on it is billed at API sticker price.

**Who does the work.** Anthropic carries out the migration manually. On the migration date it converts every Standard and Premium seat in the organization, and an admin does not have to do anything to set this off. The transition is disruptive, however: people may be unable to use Claude while the organization is being moved to the new consumption model.

**What carries through.** The company keeps its existing account, and no new org is created. These all stay as they were:

- the organization ID and UUID
- user accounts and sessions
- SSO and domain verification
- conversations, projects and memories
- Compliance API access and keys
- admin roles and permissions
- feature and capability toggles

**What looks different.** Seat type labels that read Standard or Premium become Claude Enterprise, and billing line items use the new seat name. Organizations that use SCIM provisioning with their identity provider may need to update their SCIM group mapping labels.

**How tool access is controlled.** Under single-SKU consumption, meaning one seat product for everyone, seat tiers no longer decide which tools a user can reach. Admins manage that through role-based access controls (RBAC). Anthropic recommends that an organization needing to keep specific users out of tools such as Claude Code or Cowork configure its RBAC policies before migrating.